**Cowork, Cowork in the cloud, and Chat and Cowork unified**

Custom roles on Claude Enterprise plans include three Cowork-related capabilities. Cowork grants access to Claude Cowork. "Cowork in the cloud" lets members run Cowork tasks on Anthropic's infrastructure instead of their own computer, so tasks can keep running across desktop, web, and mobile. "Chat and Cowork unified" lets members use the new unified Claude experience, which combines chat and Cowork. If the organization has a deprecation date for the separate chat and Cowork experience, these three stop being separate role capabilities after that date.